Three kinds of program in a podcast-transcription pipeline need to prove who they are, and the developer wiring them up has been passing one shared secret to all of them. The pipeline runs on self-hosted Claude Managed Agents, where the team hosts both the agent service and the sandboxes. That deployment separates authentication into three credentials:

- **Server API key:** authenticates requests to your server. The upload script and other applications hold it, along with the `ant` CLI and the admin CLI.
- **Inference credential:** authenticates the server's model calls to your inference provider. The server holds it, and applications and workers don't need it.
- **Environment key:** held by the workers that poll the server, which are the programs that run the agent's shell and file tools. It covers one environment's work queue and that environment's sessions.

The developer replaces the shared secret with these three credentials.